One npm install and one import are enough to get a Claude Platform on AWS client in TypeScript. Run `npm install @anthropic-ai/aws-sdk`, make sure a region and a Claude workspace ID are available (for example in `AWS_REGION` and `ANTHROPIC_AWS_WORKSPACE_ID`, as neither has a default), and then write:

```typescript
import AnthropicAws from "@anthropic-ai/aws-sdk";
const client = new AnthropicAws();
```

Note the casing: the TypeScript name is `AnthropicAws`, while the Python SDK spells its class `AnthropicAWS`.